**Q: Was Athena Intelligence a fully autonomous agent from the beginning?**

It wasn't. Anthropic's case study says the Athena Intelligence platform evolved in step with Claude's generations. In the Claude 3 era, Athena worked mainly as a copilot: it was useful for individual tasks like querying data and drafting summaries, but multi-step workflows still broke down. With Claude Sonnet 3.5, instruction-following improved enough for Athena to reliably execute multi-step workflows described in plain English, which removed the need for custom model training. The move to end-to-end work came with Sonnet 4.5 and Opus 4.5, when the platform began planning, executing, adapting and delivering complete professional workflows.